**Q: What credentials and IDs for editing a Claude Tag Bundle's plugin list?**

Beyond the general prerequisites of the Claude Tag API (beta, Claude Enterprise organizations only), you need two things. The first is the ID of the Bundle, the object that gives Claude tools in Slack. Bundle IDs begin with `capp_`. The second is an Enterprise Admin API key, stored in the `ANTHROPIC_API_KEY` environment variable, with three scopes:

- `read:claude_tag` lets you see which plugins a Bundle holds.
- `write:claude_tag` lets you change that list.
- `read:plugins` lets you look up the IDs of your organization's plugins.

Note that the third scope has a different suffix, `plugins`, from the two Claude Tag scopes.